A page's images, styles and scripts fell outside the built-in browser's default domain policy in Claude Desktop v20.3155.1 (2026-12-24). What the policy restricted at that version were the sites that Claude opens and the frames that a page loads. This behavior applied when an administrator set the value `block` on the managed configuration key `builtinBrowserDefaultDomainPolicy`.